The Feature Factory, Michael Carpenter's self-learning development system for building on Twilio, has a Claude Code plugin as its output. Carpenter, a Twilio product director, put it this way: "The plugin packages hundreds of hours of accumulated Twilio knowledge so any developer can use Claude Code with Twilio and get the benefit of everything the system has ever learned." Anthropic's customer Q&A lists 425 API tools packaged into the plugin.